**Q: I heard the Canopy project only works with pnpm. Do I have to switch away from npm, and what else does the setup need?**

You don't have to switch. The Canopy build plan, the specification for a JIRA-like project management app in the archived `anthropics/riv2025-long-horizon-coding-agent-demo` repository, lists either pnpm or npm for package management. Its environment setup has three prerequisites in total. The first is Node.js 20+ installed for development. The second is pnpm or npm. The third is a modern browser, which the plan lists as Chrome, Firefox, Safari or Edge. The repository was built for the AWS re:Invent 2025 demo and no longer receives updates.